Several administrators share the Claude Console at a company that sells a classroom quiz generator hosted on Azure. The app's owner wonders what would happen if one of them someday changed the Microsoft sign-in address on file, and whether her access rule would still insist on the right directory.

In Workload Identity Federation, that address is the `issuer_url` of the federation issuer, for example `https://login.microsoftonline.com/<TENANT_ID>/v2.0`. It already restricts tokens to one Microsoft Entra tenant. The issuer record can be edited later, though, so the federation rule should pin the tenant a second time with `claims.tid`. This is defense in depth against configuration drift.

```json
"claims": {
  "oid": "<OBJECT_ID>",
  "tid": "<TENANT_ID>"
}
```

The `tid` check sits beside the `oid` match and does not replace it. A rule with only `audience` and `tid` does not identify a specific workload.